`anthropic_beta_claude_tag_slack_workspace`, a resource of the Anthropic Terraform provider, carries a warning about workspaces connected in claude.ai. Such a Slack workspace stores `enabled = false` until Claude Tag is launched there. If an apply clears that value, Claude can turn on before that setup has saved a monthly spend limit for Claude Tag. The provider's documentation says to check the limit in claude.ai, in Settings under Usage.